**`schema` size limit in auto mode**

The `schema` option on an `agent()` call, which makes a Claude Code dynamic workflow subagent return JSON of a given shape, has a size limit in auto mode from February 16, 2027. Auto mode is the permission mode where a classifier reviews actions. For the subagent to start in that mode, the schema must stay within 4,096 characters, and descriptions are excluded from the count. Over that limit, the call resolves to `null`.